`config.ts` in the Claude Customer Support Agent quickstart decides whether the left and right sidebars are included. It exports a `config` object with two booleans, `includeLeftSidebar` and `includeRightSidebar`, each read from an environment variable. A value is true only when its variable equals the string "true".

```typescript
type Config = {
  includeLeftSidebar: boolean;
  includeRightSidebar: boolean;
};

const config: Config = {
  includeLeftSidebar: process.env.NEXT_PUBLIC_INCLUDE_LEFT_SIDEBAR === "true",
  includeRightSidebar: process.env.NEXT_PUBLIC_INCLUDE_RIGHT_SIDEBAR === "true",
};

export default config;
```